**Q: I resumed a Claude Code session and my long MCP job now says the server is "not configured in this session". I may have renamed the server. What now?**

The full message on the MCP task (a long tool call running as a job on an MCP server) is `server '<name>' is not configured in this session; the task may still be running on it`.

First consider whether the server is a claude.ai connector that is still loading. If so, wait for it. Otherwise, restore the server under the same name it had, then resume the session again. If you renamed it, change the name back. This configuration message stays on the `/tasks` entry even after Claude Code regains contact.